A backend developer at a logistics company is reading the traffic logs of a machine that runs sandboxes for Claude sessions. She notices POST requests ending in `/ack` and wants to know what they are and what they need.

Those requests go to Acknowledge Work, a beta endpoint of the Claude API for self-hosted environments. Its method is POST and its route is:

```
POST /v1/environments/{environment_id}/work/{work_id}/ack
```

Two values fill the path, and both are strings. `environment_id` names the self-hosted environment, and `work_id` names the work item, a unit of work waiting in that environment's queue. The calls in her logs most likely come from the pre-built environment worker in the SDKs and CLI, which calls this endpoint automatically, so she has no need to send it herself.